Enter and Esc each send an event in the terminal view of `ant beta:sessions connect`, the `ant` CLI command that attaches to a Claude Managed Agents session. Enter submits the typed input as a `user.message` event. Esc interrupts the running agent by sending `user.interrupt`. Because Enter submits, a newline inside the input is inserted with Alt+Enter or Ctrl+J.